**Remote and local GitHub connectors compared**

The remote and local GitHub connectors for Claude Desktop on third-party inference offer the same family of GitHub tools. They differ in server location and authentication. The remote connector's server runs on GitHub's infrastructure and uses a personal access token that the admin issues and distributes. The local connector's server is bundled in the app and runs on the user's device. Its users sign in through OAuth device flow, with the token stored encrypted on the device. In Claude Desktop 20.10192.0 or later they can use their GitHub CLI sign-in instead, and GitHub CLI keeps the token.